**Q: Hi! Scheduled scanning on one of our Claude Code Security projects got paused and nobody remembers doing it. Which compliance event should I dig into?**

Start with `claude_code_security_scan_project_updated` in the Compliance API activity feed (`GET /v1/compliance/activities`). It is recorded when a user pauses or unpauses a Claude Code Security scan project's scheduled scanning, lifts a billing pause on the project, or changes its settings. The same type also covers a project being archived, unarchived, created or migrated to a new product experience. Match your project on `scan_project_id`, then read `action` for the state change and `actor` for who performed it.

```
GET /v1/compliance/activities?activity_types[]=claude_code_security_scan_project_updated
```